`disableDeploymentModeChooser` is a required key in the device profile that connects Claude Desktop to Claude for Government across a fleet. Set to `true`, it hides the claude.ai sign-in option in the app. Claude for Government sends this same setting itself, but that does not make the key optional: the profile has to set it too. In a Windows `.reg` file the value is written as a string:

```text
"disableDeploymentModeChooser"="true"
```